**I assumed `last_heartbeat` in the Claude API work heartbeat response would be a Unix epoch number, or null if nothing was recorded. Is that right?**

Neither assumption holds. In the response of the beta Record Heartbeat endpoint (`POST /v1/environments/{environment_id}/work/{work_id}/heartbeat`), used for self-hosted sandbox environments, `last_heartbeat` is a string. It carries an RFC 3339 timestamp for the most recent heartbeat recorded on that work item. When no heartbeat has been recorded, the value is an empty string.

If you use the field for the next request's `expected_last_heartbeat` parameter, send it back exactly as the server gave it.